**Why would I need a whole new key vault just for the agent server? Isn't a prefix enough?**

On Azure it isn't. A self-hosted Claude Managed Agents server writes its secrets under a prefix, but an Azure role applies to the entire key vault and can't be narrowed to that prefix. The deployment therefore needs a key vault of its own, and that key vault has to use Azure role-based access control. Point the server's settings file at it:

```yaml
secret_store:
  type: azure_key_vault
  vault_url: https://my-vault.vault.azure.net
  prefix: cma-server-prod--
```

The server signs in to Azure Key Vault with Microsoft Entra ID, the same way that it authenticates for Microsoft Foundry. Changing `vault_url` or `prefix` later hides earlier secrets from the server until you restore the old values.